Output from the `/legal-clinic:draft` skill, in Anthropic's claude-for-legal repository, opens with a header placed above the drafted clinic document. Its text reads:

```
AI-ASSISTED DRAFT — REQUIRES STUDENT ANALYSIS AND ATTORNEY REVIEW
This is a starting point, not final work product.
Every [VERIFY] and [FACT NEEDED] flag must be resolved before filing.
```

The [VERIFY] flag marks an assertion that needs checking, and [FACT NEEDED] marks a fact missing from the case notes.